**Q: I assumed evaluating Claude takes an engineering team and a test harness. Can a non-developer do it?**

Yes, a simple eval (evaluation) of Claude needs no complex infrastructure. It has four steps:

1. Gather 5-10 examples of a task you do regularly, such as emails, reports or analyses you have produced.
2. Write test prompts that would generate similar outputs, including the context you would naturally have.
3. Run the prompts and compare Claude's responses with your examples. Check whether the key information is captured, whether tone and style are appropriate, and what is missing or could be improved.
4. Refine by adjusting prompts, adding examples that show Claude what good looks like, or identifying where human review is essential.